**MCP Inspector (`@modelcontextprotocol/inspector`)**

The MCP Inspector, run from the package `@modelcontextprotocol/inspector`, opens an interactive UI for exploring an MCP server by hand. For a built Node server, it is started through `npx`, followed by the command that launches the server:

```bash
npx @modelcontextprotocol/inspector node dist/index.js
```

The Node/TypeScript SDK v2 guide of Anthropic's mcp-builder skill lists this command for manual exploration, next to its automated self-check script, which calls the server's tools and exits non-zero on any failure.